**Code review question: a teammate populates `remaining` in our tool loop, but we never summarize or drop messages. Needed?**

Remove it. For a loop that resends the full, uncompacted history on every request, `task_budget` should contain only `type` and `total`, and the server tracks the countdown on its own:

```python
output_config = {
    "effort": "high",
    "task_budget": {"type": "tokens", "total": 64000},
}
```

This Python snippet is for the Claude API's task budgets beta (header `task-budgets-2026-03-13`, supported on models such as `claude-opus-5-6`). The `remaining` field is optional and serves clients that compact or rewrite history themselves. Decrementing it while also resending everything under-reports the budget, which makes the countdown drop too quickly and causes a model like `claude-opus-5-6` to finish earlier than the budget allows.